**Where the conversation goes in a recipe app's JSON**

A meal-kit company assembles raw HTTP request bodies for a feature that writes month-long menus. Its serializer currently emits `max_tokens` first, and the team raises that number whenever a menu needs continuing. They run on Claude Models on Google Cloud (Google managed) with prompt caching.

The continuing is handled by Resumable Messages, in beta under the header `resumption-2026-10-08`, which resumes a stopped turn with a token. Combined with prompt caching on this platform, it carries an ordering rule. In every request body of the turn, `messages` must come before `resumption` and before any other top-level field that changes during the turn. Here that means moving `max_tokens` below `messages`, along with `stream` or `service_tier` if those vary.

Teams on the Python, Go, Java, or PHP SDK follow a different rule: they hold `max_tokens` constant for the whole turn instead of ordering fields.